Agents in the Claude Cookbook's async multi-agent orchestration recipe never have to poll for peer messages. Whatever has accumulated in an agent's inbox is collected once the turn's tool calls finish, and it is added to the content of the final tool result that goes back to Claude. One Python line does the attaching, where `inbox` holds the drained messages and `hub.render` converts them to text:

```python
results[-1]["content"] += hub.render(inbox)  # ← the key line
```

This technique, the central pattern of the recipe, is inline message delivery.